Running a plumbing business means two kinds of paperwork for Abdul: messages to customers and crew, and the money side of each job. He wants to know whether Claude can reach the tools he already uses for both.

The Zapier connector for Claude lists apps for each. For messages, it covers Gmail, Outlook and Mailchimp; Slack, Teams, Telegram and Discord; and Twilio, SMS and WhatsApp. For finance and operations, it covers QuickBooks Online, Xero, Stripe, Shopify, Square and Jobber. If Abdul texts customers over WhatsApp and keeps his books in QuickBooks Online, both are on the list. He could begin with one of the listing's sample questions, "Which QuickBooks invoices are unpaid?", as a one-off request from the chat.